**Q: In an embeddings tool search for Claude, is semantic match the only thing I can rank on? Some of my tools are cheaper or more dependable than others, and I'd like those to surface first.**

Semantic match doesn't have to be the only signal. The Claude Cookbook recipe "Tool search with embeddings" (November 24, 2025) suggests adding tool metadata to the search ranking and names three kinds: usage statistics, cost information and reliability scores. Cost information and reliability scores correspond to your case.

The recipe's tool search is client-side Python, so your application produces the results that Claude receives after calling the `tool_search` tool. Metadata ranking appears among the recipe's next steps, as an extension for you to implement.